# Worked example: measuring three effort levels in Claude Code

This exercise runs one prompt three times on one model to show what the effort level changes. Effort tells the model how many resources to spend: the lowest level means fewer tool calls, fewer tokens and less work overall, while max means using as much as the task needs.

The `/usage` command reports only the session you are in, so the comparison needs three fresh sessions, and you record each token count yourself. Start from an empty folder outside any repo:

```bash
# run 1 · low
mkdir effort-low && cd effort-low && claude --effort low
# run 2 · default
cd .. && mkdir effort-default && cd effort-default && claude
# then run /effort auto
# run 3 · max
cd .. && mkdir effort-max && cd effort-max && claude --effort max
```

Runs 1 and 3 use the `--effort` flag because it applies to that session alone. Run 2 needs `/effort auto`, which resets to the model default, because a level from low through xhigh set earlier with `/effort` would otherwise carry over. The other interactive methods also affect future sessions: `/effort` with no arguments (a slider), `/effort` plus a level name, and the left/right arrow keys inside `/model`.

Paste the same prompt into each session:

```text
Write a script that converts a CSV file to JSON. Save it as csv_to_json.py in this folder. Test it on this CSV, saved as sample.csv:
name,team,start_date
Priya,Payments,2024-03-18
Marcus,Platform,2023-11-02
Lena,Support,2025-01-27
```

When Claude hands the work back, run `/usage`, write down the session's token total, then run `/exit`. The counts should climb from low to max, and all three folders should hold a working converter.